To tell that two governed requests came from one account, an AI security server can compare a tagged identifier of the form `user_01AbCd...`, which doesn't change between that account's requests. It arrives as `id`, next to the user's `email_address` and `groups`, and any of the three may be null. A `type` discriminator, `"user"`, sits beside them. These values form the `actor` object of the prompt frame that Inference hooks sends for Claude Enterprise organizations before inference.